# Code review: an advisor tool definition with three mistakes

A pull request adds the advisor tool (beta header `advisor-tool-2026-03-01`) to a Python service that calls the Claude Messages API. The tool lets the executor model, here `claude-sonnet-5`, consult a stronger advisor model. The submitted definition:

```python
# The executor will pass its question in the tool input.
advisor_tool = {
    "type": "advisor_20260301",
    "name": "planner",
    "model": "claude-opus-5-6",
    "cache_control": {"type": "ephemeral", "ttl": "1h"},  # cache advisor transcript
}
```

**On `name`.** This value isn't free to choose. It must be `"advisor"`, just as `type` must be `"advisor_20260301"`. The third required field, `model`, is present and correct.

**On `cache_control`.** The advisor tool does accept this property, along with the other generic tool properties `allowed_callers`, `defer_loading` and `strict`. But the parameter for the stated goal is `caching`. It enables prompt caching of the advisor's own transcript from one call to the next in a conversation, with a `ttl` of `"5m"` or `"1h"`. It is omitted here, so it is `null` and off. Note that `caching` differs in kind from `cache_control` on content blocks. It marks no breakpoint and simply switches caching on or off, leaving the server to place the cache boundaries.

**On the first comment.** Please remove it. The `input` of the advisor's `server_tool_use` block is empty every time, so no question travels that way. The advisor's context is built by the server from the transcript.

Suggested version:

```python
advisor_tool = {
    "type": "advisor_20260301",
    "name": "advisor",
    "model": "claude-opus-5-6",
    "caching": {"type": "ephemeral", "ttl": "1h"},
}
```